**Q: My guess is that connecting AI agents to existing systems is the biggest obstacle to scaling them. Does the data agree?**

It does. The survey behind the 2026 State of AI Agents Report, which Anthropic ran with the research firm Material, pointed to three primary challenges, and integration with existing systems had the highest figure at 46%. Data access and quality followed at 42%, and change management needs came third at 39%. Anthropic's December 9, 2025 summary raised these challenges in discussing how leaders can scale agents strategically in 2026. The responses came from over 500 technical leaders across industries and company sizes.